A product marketer overhears an attendee mocking another person's accent at Anthropic's conference. She wants it to stop but would rather her name stay out of it. The Code with Claude Code of Conduct lets her report either personally or anonymously. She has two routes to conference staff: in person at the registration desk at the main entrance, where staff are available throughout the conference, or by email at codewithclaude@regsvc.com. Speaking up herself is optional. A witness who feels comfortable may tell the person that the behavior is inappropriate and ask them to stop. Should the behavior continue, or should she be uncomfortable speaking directly, she is asked to contact staff as soon as possible. According to the Code of Conduct, a staff member will immediately address the issue and take appropriate further action.